**Our execs mostly use Claude on their phones and tablets. They'll just sign in to the mobile app with the new cloud-provider setup, won't they?**

They can't. Claude Desktop on 3P, which runs inference through a third-party provider, has no mobile app and no claude.ai in a browser. Claude runs only in the desktop app, on macOS and Windows, with Linux in beta.

While planning your move from Claude Enterprise, list everyone who relies on the Claude mobile apps or on claude.ai in a browser. Executives working from a phone or tablet are a typical case. Then decide whether those people keep their Claude Enterprise seats.